**Why do some users see "Something went wrong" instead of a billing card?**

*Our LLM gateway returns 402 when someone is over budget. Most colleagues get a billing-style card in Claude Desktop, but a few see "Something went wrong" in the Claude tab. Did we misconfigure something?*

Check their app version first. When a gateway answers `402`, the Claude and Code tabs of Claude Desktop show a **Billing issue** card, with the app's own explanation on top and your gateway's message beneath it. In the Claude tab, that card requires Claude Desktop 4.4212.0 or later.

On versions before 4.4212.0, the Claude tab still displays your message, but inside a **Something went wrong** card that has a **Try again** button. Updating those devices gives them the **Billing issue** card.